`client.leave(true)` ends a Zoom Video SDK session for everyone, but only when a host or co-host calls it. When a participant calls `leave(true)`, that participant alone leaves. The authorization reference in the partner-built Zoom plugin for Claude notes that host and co-host status comes from the `role_type` claim in the user's JWT, where 1 yields host or co-host and 0 yields participant.

```javascript
client.leave(true)
```